A support team lead is puzzled. His chatbot closes nearly half of incoming messages, yet his agents seem as busy as before. He wonders why the headline number has not eased the workload.

Dimitri Masin, Neal Lathia and Danai Antoniou recognized this pattern while at Monzo, according to Anthropic's case study on Gradient Labs. Companies reported customer support automation rates of 40-50%, but they were only automating simple queries that required minimal time anyway. Removing quick questions raises the percentage while saving little effort. The insight revealed where the real opportunity lay: automating complex, time-consuming queries that create meaningful operational impact. Gradient Labs, which builds a Claude-powered support platform for financial institutions, pursued that opportunity. For the team lead, the useful check is whether the automated half consists of the easy messages or the long ones.